**Q: Where does the Rust MCP weather server get its data, and how does it cope with JSON keys like `areaDesc` when my fields are snake_case?**

The Rust Model Context Protocol (MCP) weather server calls the National Weather Service API, with the base URL and user agent stored as constants. Responses are deserialized with `serde` into structs marked `#[derive(Debug, Deserialize)]`, and a `#[serde(rename = "...")]` attribute maps each camelCase key to a snake_case field:

```rust
use serde::Deserialize;

const NWS_API_BASE: &str = "https://api.weather.gov";
const USER_AGENT: &str = "weather-app/1.0";

#[derive(Debug, Deserialize)]
struct AlertProperties {
    event: Option<String>,
    #[serde(rename = "areaDesc")]
    area_desc: Option<String>,
    severity: Option<String>,
    description: Option<String>,
    instruction: Option<String>,
}
```

The `ForecastPeriod` struct uses the same attribute for `temperatureUnit`, `windSpeed`, `windDirection` and `detailedForecast`.